**Q: I run our organization's admin scripts in Java. When did the Organization API go GA in the Anthropic Java SDK, and when did spend limits and plugin management show up?**

A: Version 2.67.0 of the Anthropic Java SDK (2026-09-30) made the Organization API endpoints generally available (GA). It also added these to the Admin API:

- Claude Enterprise analytics, spend limits, and RBAC (role-based access control) groups and roles
- per-user usage and cost reports in analytics
- Plugins and Plugin Marketplaces

Removing a plugin's org-wide installation setting became possible in that release as well. The endpoint that lists spend limits came separately, in version 2.68.0, which was released the same day.